**How to pick scopes for a Zoom usage and rooms monitor**

These steps use the granular OAuth scopes reference shipped with the partner-built Zoom plugin in Anthropic's knowledge-work-plugins repository. In that reference each Zoom API endpoint is matched to a granular scope, the permission string it needs.

1. **Start from the Dashboards pattern.** Every endpoint in the Zoom Account Dashboards group has a scope written `dashboard:read:<resource>` followed by `:admin` or `:master`. Both variants are listed for each endpoint. Only read scopes appear, and none comes without a suffix.
2. **Add Zoom Rooms.** Three scopes cover five endpoints. `dashboard:read:list_zoomrooms` applies to List Zoom Rooms and Get top 25 Zoom Rooms with issues, `dashboard:read:issues_zoomroom` applies to Get issues of Zoom Rooms and Get top 25 issues of Zoom Rooms, and `dashboard:read:zoomroom` applies to Get Zoom Rooms details.
3. **Add port usage.** CRC stands for Conference Room Connector, and Get CRC port usage needs `dashboard:read:crc_port_usage`.
4. **Add client and chat data.** List the client versions needs `dashboard:read:client_versions`, and Get chat metrics needs `dashboard:read:chat`.
5. **Add meeting quality.** Get meeting quality scores is listed with `dashboard:read:meeting_quality_score:admin` and `dashboard:read:meeting_quality_score:master`.

Written out with the `:master` suffix, the complete set for this monitor is:

```
dashboard:read:list_zoomrooms:master
dashboard:read:issues_zoomroom:master
dashboard:read:zoomroom:master
dashboard:read:crc_port_usage:master
dashboard:read:client_versions:master
dashboard:read:chat:master
dashboard:read:meeting_quality_score:master
```